**Is the Compliance API just a chat export? A colleague described it that way, and I'd like to know if projects or user records are in there too.**

Chats are only one of six kinds of data. For a Claude Enterprise organization, the Compliance API retrieves the following for audit and export:

- Activity
- Chats
- Files
- Projects
- Session transcripts
- Users

So projects and users are both included. You get the data by calling Anthropic's API, and the feature works after the fact, on what has already occurred. It retrieves records and doesn't decide whether a request proceeds. That decision belongs to Inference hooks, a separate Claude Enterprise feature that allows or denies governed requests before inference runs.